Mara builds a research tool in which agents work inside Managed Agents sessions on the Claude API. One of her users attached the wrong item to a session and wants it gone, while the session itself stays. Mara needs a call that targets that single item.

The beta Delete Session Resource endpoint does this. It is a DELETE request whose path names the session and then the resource within it:

```
DELETE /v1/sessions/{session_id}/resources/{resource_id}
```

Each request deletes one resource from one Managed Agents session. Mara fills in the session's ID and the resource's ID and sends the call with the header `anthropic-beta: managed-agents-2026-04-01`, since the endpoint belongs to the beta API. A 200 response carries `"type": "session_resource_deleted"`, which her tool can use to tell the user that the item was removed.